Wedia's Claude-powered digital asset management system enables rapid ingestion of legacy image libraries, that is, existing collections of images that have to be brought into the platform. Anthropic's Wedia case study puts a number on the change: work that previously took 6 months when done manually could be completed in 2 weeks once Claude was integrated to generate image metadata automatically.